An on-call assistant for a hosting company pulls logs, queries metrics and then proposes a fix. Its developer notices that it sometimes accepts an empty or noisy log result and moves straight to the next command. She wants it to stop and judge what came back.

A prompt can steer Claude's thinking in two places: before the response begins, and between tool calls. Thinking between tool calls is called interleaved thinking, and it is the part that fits this problem. An instruction like the following directs Claude to reflect on results:

```text
After receiving tool results, carefully reflect on their quality and determine optimal
next steps before proceeding. Use your thinking to plan and iterate based on this new
information, and then take the best next action.
```

For the on-call assistant, that means assessing whether the logs are usable, revising the plan, and only then choosing the next query.